"Someone told me Claude can pull in outside tools while I write, but I can't find the menu," says Priya, a grant writer working in Claude for Word. She has been looking through the document and the chat history without success.

The feature she wants is Connectors, which link external tools to give Claude context beyond the file or email that is open. The list sits next to where she types:

1. Find the chat input in the add-in.
2. Click the **+** button below it.
3. Select **Connectors** to see the available options.

These steps apply in any Claude for M365 add-in, so Priya can repeat them in Excel, PowerPoint, or Outlook. With a direct Claude account sign-in, connectors are enabled in Claude settings; through a third-party platform, they are the MCP servers her admin configures.